An e-discovery project manager wants to release a batch of documents today. Several may have lost their protection through waiver, and he asks whether the AI review can simply clear them.

Under the privilege-log-review skill in the litigation-legal plugin of Anthropic's claude-for-legal repository, two conditions stand in the way. First, Claude is told to confirm the forum's waiver doctrine for each privilege claimed before recommending production of anything. A document withheld as both attorney-client privileged and work product needs both doctrines checked, because the skill treats attorney-client waiver as often broad and work-product waiver as narrower. Second, `[UNCERTAIN]` flags stay on waiver calls until counsel confirms.

For the project manager, this means the waiver questions remain marked `[UNCERTAIN]` in the reviewed log, and an attorney has to confirm them before the flags come off.